Typing a request such as "visualize how this might change over time" or "draw this as a diagram" is how a user can directly ask Claude for a visual in a chat. Without such a request, Claude decides when a topic calls for one. Anthropic said on March 12, 2026 that this capability, Claude's in-line interactive charts, diagrams and visualizations, would be on by default.